**Q: Minimum quality bar in the frontend-design skill?**

The skill calls it a "quality floor," meaning a baseline that the work has to meet. Anthropic's frontend-design skill, part of the claude-plugins-official repository, names five items that Claude should build to:

- The design is responsive down to mobile.
- Keyboard focus is visible.
- Reduced motion is respected.
- The result is visually accessible.
- Color palettes are harmonious.

One condition comes attached. Claude is told to reach this floor "without announcing it," so the five qualities are supposed to be present in the finished interface with no attention drawn to the fact that they were met.